An HR coordinator answers policy questions with Claude by hand. She opens the employee handbook, hunts for the pages that seem to apply, copies them into a prompt, and adds the employee's question. She asks a developer colleague whether software could do that hunting.

Her workaround is a manual version of Retrieval Augmented Generation (RAG), which works in two stages. The first is a preprocessing step, in which the document is broken into smaller pieces called chunks. The second happens for each user question: the application finds the chunks relevant to that question and includes only those in the prompt to Claude.

For the handbook, the developer would split the text into chunks up front. When someone asks about vacation days, the application would search the chunks, pick the ones on leave, and send them to Claude together with the question.